To have Claude summarize a conversation at a moment your application picks, you send a Messages API request containing `"compaction": {"type": "summarize"}`. Claude answers with a summary block and generates no normal reply. This capability, called on-demand compaction, is in beta, so the request has to opt in through a beta header. The required value is `compact-2026-09-04`, and it stays on subsequent requests that send the signed summary block back.